**How to set up an event inbox for an always-on agent**

An always-on agent can be triggered by many kinds of events, including webhooks, scheduled tasks and background jobs. Anthropic's guide "Building always-on agents" (November 13, 2026) routes all of them through an event inbox, a durable list that every event source writes to so that a single worker can start runs without losing or duplicating events. A run is one period of the agent's work. Letting each source call the agent directly is tempting, but two events arriving together can start competing runs, and a crash can lose an event entirely.

These steps follow the guide's simplest version, which has three components.

1. **Create the durable list.** This is usually a database table. A relational database works well, with each event appended as a new row.
2. **Track status and remove duplicates.** The inbox should record the status of every event. Events can be deduplicated using unique identifiers supplied by the source.
3. **Add a handler.** The handler, usually an HTTP endpoint, writes events to the list.
4. **Keep the handler fast.** It should acknowledge events quickly, because some sources, such as webhook providers, treat slow responses as failures. Lightweight checks can stay in the handler. Deeper verification, such as checking for prompt injection, should be done during the run.
5. **Add a worker.** The worker, usually a background service, reads from the list.
6. **Choose the scope.** The guide recommends one inbox per user as a starting point, split further if more parallelism is needed.